**Imported a Claude Tag channel into Terraform. Is it protected, or must I opt in?**

It is protected already. The `deletion_protection` argument of `anthropic_beta_claude_tag_slack_channel` is on by default, and that default includes channels you import. While it is `true`, a plan that would destroy the channel resource fails.

The protection doesn't block a `removed` block or `terraform state rm`. Both are ways to stop managing the channel while keeping it in Claude Tag, and you can use either one with protection left on. The resource relies on the Claude Tag API, which is in beta and offered to Claude Enterprise organizations only.